**We run Claude for Government with Cowork on and Chat off. Will that combination keep working, and can I pin the home screen with `desktopHome` in our device management profile?**

It stops working for newer versions. From November 10, 2026, members whose settings give them Cowork (longer tasks that Claude works through on its own) get the **Standard** home in Claude Desktop 4.29.0 or later. Standard combines Chat and Cowork. For those members, turning off Chat has no effect, and neither does turning off Advanced file analysis.

The device management profile is the wrong place to change the home. Leave `desktopHome` aside and use the **Claude Desktop home** setting on the **Config** page in the admin portal.